Some Enterprise Admin API keys, in some organizations on Claude Platform, can read a flagged message that was sent with a user profile through the Safety Cases API (beta). An access token can't. Holding such a key is only half of the requirement, because the read also has to carry the ID of that message's user profile in the `anthropic-user-profile-id` header. Omitting the ID returns a 404 error, and supplying the ID of a different user profile returns a 404 as well.